**Troubleshooting: a fallback credit did not change the bill (beta Claude Messages API)**

*Symptom.* A request was refused, the refusal's `stop_details` supplied a `fallback_credit_token` (an opaque code that refunds the cache-miss cost when the request is retried on the fallback model), and the retry does not seem to have been repriced.

*Check whether an outcome was reported.* Look at `usage.fallback_credit` on the retry's response. Any non-batch request that carried the token gets this object, whichever of the two redemption modes it used: the unchanged body, or the body plus an appended `assistant` message. A batch item accepts the token, ignores it and returns no outcome object.

*Read `status.type`.* The value `redeemed` means the retry is billed as though the conversation had been on the retry model from the start. This status also appears when the shift works out to zero because there was nothing to move, so an unchanged bill is not proof of failure. The value `not_applied` means no reprice happened, and `reason` gives the cause.

*Read `reason`.* It is a closed enum with twelve members: `body_mismatch`, `continuation_excluded`, `continuation_only`, `expired`, `invalid_target_model`, `not_enabled`, `reprice_unavailable`, `temporarily_unavailable`, `variant_fields_present`, `wrong_organization`, `wrong_platform` and `wrong_workspace`.

*If the reason is `variant_fields_present`.* The status then includes `remove_to_redeem`, an array naming the request fields to remove so that a retry can redeem the token. The retry that was already served has been billed at normal price, and nothing is redeemed retroactively. A corrected request sent within the token's five-minute window can still redeem it.